A web server, a cache client, an HTTP client, a form-body encoder and an environment-variable loader are the five pieces needed to run a Zoom Server-to-Server OAuth app that caches its token in Redis. They map to the npm packages `express`, `redis`, `axios`, `query-string` and `dotenv`. The dependency step of "S2S OAuth with Redis Caching (Production Pattern)", an example in the partner-built Zoom plugin's oauth skill, adds them all at once:

```bash
npm install express redis axios query-string dotenv
```